**A final `assistant` message: which Claude models reject it**

A final `assistant` message written by the developer is called a prefill in the Claude Messages API, and most models refuse it. Only Claude 4.5 and earlier models accept one, provided they aren't retired on the platform in use. Every other model, `claude-opus-5-6` included, answers with a 400 error. Support is a property of the model, so the API version sent with the request has no effect on the outcome.